**Can I ask Claude something quick without cluttering the conversation?**

*Halfway through a long refactor in Claude Code I keep wanting to ask little things, like why it picked a certain function. I don't want those exchanges piling up in the chat. Is there a trick?*

Use `/btw`. It's the Claude Code command for side questions: you ask about the current session, and the question isn't added to the conversation. Put your question right after the command name:

```
/btw why did you choose that function?
```

Claude Code only recognizes a command at the start of your message, so `/btw` has to come first. Everything after it is treated as the question.